**Is there a dedicated error type or status field for element IDs like `ref_3` that my browser can't resolve anymore?**

You use the normal error result, and the text does the explaining. In Claude's browser use tool (`browser_toolset_20260801` on the Claude API), values such as `ref_3` are element references that point to items on a page. When one is stale or unknown, answer the call with `is_error: true`, echo `"toolset_name": "browser"`, omit any `browser_state` block, and tell Claude to read the page again:

```json
{
  "type": "tool_result",
  "tool_use_id": "toolu_01D7FLrfh4GYq7yT1ULFeyMV",
  "toolset_name": "browser",
  "is_error": true,
  "content": "Error: ref_3 is stale or not found on the current page. Re-read the page to get fresh references."
}
```

References are best-effort: highly dynamic pages, such as virtualized lists or pages that re-render on scroll, might not expose stable ones.